**Poll mode (`events/poll`) in MCP Events server SDKs**

Poll mode is the request/response delivery mode of the Model Context Protocol (MCP) Events Extension, and its method is `events/poll`. The non-normative SDK guidance of SEP-3415 (2026-10-05) describes the server side in one step: when an `events/poll` request comes in, the SDK invokes the author's check function, which looks for changes since a cursor, and sends back what it returns. The server is stateless in this mode.